**A wedding venue finder with faraway results and huge pages**

Couples using a venue finder see halls on the wrong continent, and venue brochures fill the agent's context. The developer's workaround is a prompt asking for nearby places and short reads.

Claude Managed Agents has a setting for each problem, and each belongs to one tool. `user_location`, for `web_search` only, localizes results and has the same fields as the Messages API `user_location` parameter. `max_content_tokens`, for `web_fetch` only, caps the fetched page content included in the context and must be a positive integer.

```python
client = Anthropic()

agent = client.beta.agents.create(
    name="Venue Finder",
    model="claude-opus-5-6",
    tools=[
        {
            "type": "agent_toolset_20260401",
            "configs": [
                {
                    "name": "web_search",
                    "user_location": {
                        "type": "approximate",
                        "country": "US",
                        "timezone": "America/Los_Angeles",
                    },
                },
                {"name": "web_fetch", "max_content_tokens": 20_000},
            ],
        }
    ],
)
```

In the Claude Console, both are set in the **Raw** view of the agent's configuration.